Two consecutive `assistant` messages at the start of a Claude API request can be correct after on-demand compaction (beta header `compact-2026-09-04`). Consider a recipe-app chat whose last summarized message asks for Recipe field names. The answer arrives while the summary is being written, so the summary does not cover it. The application places the `compaction` block first and the answer after it, unmodified. Letting later turns trail the block in this way is the basis of compaction in the background.